Before his documentation team adds anything to Claude, Olav, their technical writing lead, writes down which actions the addition offers. His writers want to work on their diagrams and documents from Claude, and he particularly wants to know whether removing things and exporting them appear alongside creating them.

The Eraser listing in the Claude marketplace, which connects Claude to diagrams, documents and files in a user's Eraser workspace, names ten tools:

```
get
list
search
generate
generateEdit
create
update
delete
export
selectTeam
```

Both `delete` and `export` are among them, which answers Olav's question. He copies the names exactly as the listing spells them: eight are single lowercase words, and two, `generateEdit` and `selectTeam`, join two words with a capital letter in the middle. His note records ten tools in total for the Eraser listing.